Context7, which fetches up-to-date documentation and code examples into a language model's context, lists two tools on its Claude marketplace page. The first is named `resolve-library-id` and the second is named `query-docs`:

```
resolve-library-id
query-docs
```

Both names appear under the Tools heading of the listing at claude.com/marketplace/plugins/context7-connector.